An operations engineer has set up nothing to collect Claude Code's event records on his team's managed machines. He assumes the records therefore cause no plugin work, until a colleague proposes installing a plugin that listens to them.

The assumption holds only without that plugin. The built-in `sec-default` mod, which guards an organization's policy, hooks the event `telemetry.log`. Where only the copy of `sec-default` built into Claude Code and the built-in `telemetry` plugin hook that event, a session with no collector skips the chain, which is the sequence of plugin hooks on the event.

Once another plugin's hook on `telemetry.log` sits beside the `sec-default` hook, this changes. The session then raises its event records through the chain even with no collector set up. Installing the colleague's plugin, if it hooks `telemetry.log`, would therefore make the team's sessions run that chain for their event records.